**Our account rep mentioned "Claude Models on Google Cloud (Anthropic managed)". That's Vertex, so I can reuse my Vertex feature notes?**

No, that name refers to a different offering. In Anthropic's docs, Claude on Google Cloud Vertex AI is called "Claude Models on Google Cloud (Google managed)". The words in parentheses are what separate the two: Google managed means Vertex AI, and Anthropic managed is its own offering.

Your Vertex notes, such as web fetch being unsupported or message threads being unavailable, describe the Google managed one. They don't establish what the Anthropic managed offering supports, so check its feature availability separately before writing code for it.